How soon will we hear if someone switches off our encryption key? The founder of a wedding-speech drafting app asks this, and her developer notes that the app sends Claude only a few requests an hour.

The relevant signal is `external_key.failed`, an organization webhook event in beta on the Claude API. Its timing depends on traffic, because Anthropic sees a refusal from the key management service (KMS) only when a request uses the customer-managed encryption key.

At about one Messages API request a minute in each workspace that uses the key, the event usually arrives within 30 minutes of the key being disabled or Anthropic's access being removed. This app is quieter than that, so it should expect a longer wait. With no requests at all, the event might not arrive. When it does arrive, requests might still be succeeding, and that doesn't make it a false alarm.